**If I already have a meeting ID, I can fetch that meeting's Zoom recordings directly without listing by user, right?**

Right. The REST API recordings reference in the Zoom plugin, found in Anthropic's knowledge-work-plugins repository, has a separate endpoint for the cloud recordings of one specific Zoom meeting:

```bash
GET /meetings/{meetingId}/recordings
```

The `{meetingId}` placeholder takes the ID of the meeting, and the path needs no user ID. The reference keeps this apart from `GET /users/{userId}/recordings`, which lists recordings for a user. It names `recording:read` as the scope required to view or download recordings.